**Authenticating Get Session Resource on Claude Platform on AWS**

The Claude Platform on AWS curl example for Get Session Resource, a Managed Agents beta endpoint, authenticates with AWS SigV4 request signing instead of an Anthropic API key. It also sends the `anthropic-workspace-id` header:

```bash
curl https://aws-external-anthropic.$AWS_REGION.api.aws/v1/sessions/$SESSION_ID/resources/$RESOURCE_ID \
    -H 'anthropic-version: 2026-10-21' \
    -H 'anthropic-beta: managed-agents-2026-04-01' \
    --aws-sigv4 "aws:amz:$AWS_REGION:aws-external-anthropic" \
    --user "$AWS_ACCESS_KEY_ID:$AWS_SECRET_ACCESS_KEY" \
    -H "x-amz-security-token: $AWS_SESSION_TOKEN" \
    -H "anthropic-workspace-id: $ANTHROPIC_AWS_WORKSPACE_ID"
```

No `ANTHROPIC_API_KEY` appears anywhere in this command.